**Can I put `^1.2.3` as my version in server.json for the MCP Registry?**

No. The MCP Registry, in preview, prohibits version strings that appear to refer to a range of versions, as a way of preventing errors. These forms are all prohibited:

- caret and tilde: `^1.2.3`, `~1.2.3`
- comparisons: `>=1.2.3`, `<=1.2.3`, `>1.2.3`, `<1.2.3`
- wildcards: `1.x`, `1.2.*`
- a hyphen range: `1 - 2`
- alternatives: `1.2 || 1.3`

Give one specific version instead. A semantic version such as `1.2.3` is the recommended format.